Daniel teaches evening programming classes and is rehearsing Anthropic's Eval-Driven Agent Development workshop, in which a Claude Managed Agent generates slide decks. His agent exists and its IDs are in place. He wants to see a single deck first as a quick check, and only afterwards produce decks for the whole test set.

One npm script handles both cases:

```bash
npm run create-slides -- technology
npm run create-slides -- --all
```

The first line runs the agent on one task, here the task called `technology`. The second runs it on all tasks, which are the 5 prompts stored in `tasks.json`.

The work is done by `src/create-slides.ts`, which starts a Claude Managed Agents session and downloads the resulting pptx, the slide-deck file. Daniel finds the output under `runs/`, where outputs land per task, ready for rendering and grading.